Priya leads a small .NET team. Their company's invoices and monthly statements are produced from one web application and two desktop programs, all built on DevExpress components, and she wants Claude to have guidance that spans all of them.

Dx Reporting, a plugin listed in the Claude marketplace, is aimed at this kind of mix. It provides skills for DevExpress XtraReports, DevExpress's reporting library, across .NET, ASP.NET Core, Blazor, WinForms, WPF and Visual Studio designer code patterns. Her web application falls under ASP.NET Core or Blazor, and her desktop programs under WinForms or WPF, so one plugin addresses the whole set. To get it, she opens the listing at claude.com/marketplace/plugins/dx-reporting and uses its "Add to Claude" link, which opens in a new tab.